**Timeline: the host's checks during one fix in the Sentry autofix quickstart**

The Sentry autofix quickstart in anthropics/claude-quickstarts runs a host server that starts one Claude Managed Agents session per Sentry issue. Its checks fall at five moments.

**Server startup.** The host looks for an active GitHub ruleset that requires a pull request for `GITHUB_BASE_BRANCH` and exits without one. The sandbox can push, so `git push origin HEAD:main` would otherwise bypass review and Sentry would resolve the issue on the next release. Classic branch protection doesn't qualify: repository admins are exempt by default, and the token is usually an admin's.

**An issue arrives.** `AUTOFIX_MAX_ACTIVE` (default 3) limits concurrent fixes. A burst of new issues is logged and skipped, which keeps it from multiplying the per-session spend cap.

**The session works.** That cap is `AUTOFIX_MAX_USD`, a hard limit that defaults to $10 at list prices. A session that reaches it pauses.

**The agent calls `open_pull_request`.** The host answers this custom tool with its own GitHub token and takes the repository, base branch and `Fixes` line from its config and the webhook. It reads the agent's text as Sentry's and GitHub's own parsers would. A title or body that would close another issue, such as `Closes #12`, is defused, and a branch whose commit messages would do that is refused. A branch that changes anything under `.github/` is refused too, since a workflow file added on a pushed branch can run in GitHub Actions before review. With the pull request open, the host replaces the session's repository token so that the session can't push again.

**The session ends.** As a backstop, the host inspects the branch once more. It closes the pull request if later commits would not pass or the branch can't be read.